`SetThreadId` on `IChatMsgInfoBuilder` places a chat message inside an existing thread in the Zoom Windows Meeting SDK. The Zoom plugin's chat example, in Anthropic's knowledge-work-plugins repository, uses it in `sendThreadedReply`, which receives the thread ID as a parameter. Alongside it the function sets `SetReceiver(0)` and `SetMessageType(SDKChatMessageType_To_All)`, and all of these come before `Build()` and `SendChatMsgTo`.

```cpp
builder->SetContent(message);
builder->SetReceiver(0);
builder->SetMessageType(SDKChatMessageType_To_All);
builder->SetThreadId(threadId);  // Reply to existing thread

IChatMsgInfo* msgInfo = builder->Build();
if (msgInfo) {
    g_chatController->SendChatMsgTo(msgInfo);
}
```